**Getting a BAA for Claude**

*We aren't a clinic ourselves, but we handle health records for one. I was told any paid business plan covers us, so can we sign the HIPAA paperwork on Claude Team?*

Not on Team. The paperwork is a Business Associate Agreement (BAA) with Anthropic, and it's available with the HIPAA-ready configuration on Claude Enterprise plans only. The requirement reaches organizations like yours as well: a clinic, a health plan, or an organization that handles health records for one needs a BAA before protected health information (PHI) goes into Claude. While you're on Team, keep PHI out of Claude entirely. If you're unsure whether HIPAA applies to you, check with your legal counsel or compliance lead.